`exportToDataWarehouse(fromDate, toDate)` is an example function in the usage reporting guide of the Zoom plugin for Claude. It fetches Zoom meetings for a date range and transforms them for BigQuery or Snowflake by copying each meeting's fields and adding two more: `_ingested_at`, an ISO timestamp, and `_source`, set to `'zoom_api'`. The insert shown targets BigQuery's `zoom` dataset and `meetings` table.

```javascript
async function exportToDataWarehouse(fromDate, toDate) {
  const meetings = await getAllMeetings(fromDate, toDate);

  const records = meetings.map(m => ({
    ...m,
    _ingested_at: new Date().toISOString(),
    _source: 'zoom_api'
  }));

  await bigquery.dataset('zoom').table('meetings').insert(records);
}
```